**Curious about a design choice. Why does claude-for-legal's litigation plugin use YAML for one thing and markdown for everything per matter? And am I locked into some special format?**

Each format in Anthropic's litigation-legal plugin suits whoever reads it. The portfolio log, `_log.yaml`, is YAML so that rollup skills can parse it; portfolio-status, for example, rolls up risk, deadlines and staleness across the log. Per-matter files such as `matter.md` and `history.md` are markdown because that is where counsel reads and edits. As for lock-in, the log and the per-matter markdown files are both checked into the folder as plain text, with nothing proprietary.